**Q: Does Claude for Manufacturing start reading our business data as soon as it tests connectors? And will it keep nagging when I don't know an answer?**

A: The approval gates of the `onboarding` skill rule out both. Step 1, which asks about your ERP, CAD, CMMS and document systems and tests the four supported connectors, must never pull business data. Step 2, the bulk document drop, reads only what you hand over, and Claude is told to classify those files before deep-reading them. On unanswered questions, the instruction is never to push for a deferred answer. "I'd have to ask" ends the question, and a deferred group goes on the gaps list with the skills it limits named.